**Q: My understanding is that Anthropic's docx-js.md tutorial prefers plain black or gray headings to colorful ones. Have I got that right, and what other design advice does it give?**

That is right. The tutorial, part of the docx skill in the Resume Generator demo of the claude-agent-sdk-demos repository, says to use colors sparingly and to default to black (000000) and shades of gray for titles and headings.

Its styling principles for Word documents built with the `docx` JavaScript library also include these:

- Establish visual hierarchy with different font sizes, with titles larger than headers and headers larger than body text.
- Add proper spacing with `before` and `after` paragraph spacing, as in `spacing: { before: 240, after: 120 }`.
- Set consistent margins, where 1440 equals 1 inch and is standard.